**What managed `extraKnownMarketplaces` and `enabledPlugins` do on a user's machine**

Once managed settings containing `extraKnownMarketplaces` and `enabledPlugins` arrive on a machine, Claude Code registers the marketplace and installs the named plugins by the user's next session at the latest. The plugins show up in `/plugin`. A user can try disabling one at their own scope, but it keeps loading, since managed settings outrank every other settings scope in Claude Code.